**`/register` and its content type in Claude connectors**

The `/register` endpoint handles dynamic client registration, one of the ways Claude becomes an OAuth client of a remote MCP server's authorization server. Requests to it use `application/json`, per RFC 7591 section 3.1. That differs from the `/token` endpoint, where Claude sends `application/x-www-form-urlencoded` bodies. A developer shouldn't assume that the body parser serving one of these endpoints also works for the other.